A site reliability engineer was browsing the anthropics/oncall-kit repository on GitHub when she opened a write-up about pipelines staying green while 9% of tests silently stopped running for 3 days. She wanted to cite it in a talk as a real outage and asked whether it had happened.

It had not. The file is `test-fixtures/corpus/postmortems/PM-INC-2005.md`, one of the test fixtures in the On-Call Kit, a reference implementation for putting Claude in a team's incident channel. A postmortem is a write-up of an incident with its action items, and this one is sample data. Two things show that: it sits under `test-fixtures/`, and its heading carries the label.

```markdown
# Postmortem: INC-2005 silent coverage loss (FICTIONAL)
```

She can use INC-2005 as an illustration, provided she presents it as a fictional example and not as a record of a real incident.